Fixing a bug or clarifying wording in the Model Context Protocol (MCP) specification requires no formal proposal. Changing the protocol itself is different, because the idea must be written up and backed by a sponsor. That sponsor can be one of MCP's working groups or the Core Maintainers. The sponsored proposal that carries a protocol change is called a Specification Enhancement Proposal, abbreviated SEP.